**Shouldn't a missing beta header give a clearer error?**

*I assumed that forgetting the beta header on a Claude Managed Agents thread call would produce a complaint about the header. A colleague says it looks like a bad URL instead. Who's right?*

Your colleague is right. Session thread endpoints, which expose the individual threads of a multiagent session, are gated behind the Managed Agents beta. A request that carries no managed-agents beta header at all gets a 404, because without the header those endpoints don't exist for that request.

A correctly spelled `GET /v1/sessions/{session_id}/threads/{thread_id}/stream` with valid IDs can therefore still come back as not found. Send `managed-agents-2026-04-01` and retry. If the 404 remains, the path or one of the IDs is wrong.